**Narrators booked for half-checked scripts**

An audiobook studio's agent prepares manuscripts in stages. When the "Mark pronunciations" stage closes, the studio's software books a narrator. One morning a narrator was booked for a job that had been stopped midway through that stage.

In Claude Managed Agents (beta), the job is a workflow run, the execution of a program the agent wrote to run many agents, and each stage is a phase. `workflow_run.phase_ended` arrives in two situations: the workflow left the phase, or the run's end closed a phase that was still open. The event doesn't say whether the phase's work completed.

Every phase that starts also ends, before the run's `workflow_run.status_ended`, so stopped and failed runs send phase end events as well. The studio can use the event to update its progress display, but booking should wait for the run's `result` and a check of the work itself.